**Q: Why do I see `--timeout 0` in one MCP tunnel shutdown command and not in another? Typo?**

It's deliberate: the two Docker Compose commands belong to different situations. For MCP tunnels on Claude Platform (research preview), stopping the tunnel stack is the first step of both breach response and ordinary teardown.

When responding to a suspected breach on Docker Compose, run:

```bash
docker compose down --timeout 0
```

For a normal decommissioning on Docker Compose, leave the flag off:

```bash
docker compose down
```

Helm deployments make no such distinction. One command serves both the breach case and the planned teardown:

```bash
helm uninstall mcp-tunnel -n mcp-tunnel
```